**How to update an access-inventory script for the Admin API on `2026-10-21`**

This procedure is for a script that reads Admin API responses to list who belongs to which role-based access control (RBAC) group and which workspace each API key serves. Claude API version `2026-10-21` stops returning several old field names.

1. **Groups.** In the create, list, retrieve and update responses for RBAC groups, read `role_ids` where the script read `roles`.
2. **Members.** Switch `group_id` to `rbac_group_id`. This covers listing and adding group members, plus the response to removing one.
3. **Roles.** When listing or retrieving RBAC roles, take the label from `display_name`, which replaces `name`.
4. **Keys.** The list, retrieve and update responses for API keys no longer have `workspace_id`. They have `scope`, and its values differ. A workspace key carries the real workspace ID in `scope.workspace_id`, even for the default workspace. An organization key has `{"type": "organization"}` and no workspace ID.
5. **The old `null` check.** Under `2023-06-01`, `workspace_id` was `null` for default-workspace keys and for organization keys alike. If the script read `null` as "Default Workspace", call List Workspaces with `include_default=true`, take the ID of the workspace named `"Default"`, and compare against it.

The Python helper below works on a key parsed from the JSON response:

```python
def describe_key(key: dict, default_workspace_id: str) -> str:
    workspace_id = key["scope"].get("workspace_id")
    if workspace_id is None:
        return "organization"
    if workspace_id == default_workspace_id:
        return "Default Workspace"
    return workspace_id
```

Leave the `workspace_id` filter on the API key list endpoint alone. It works as it did before.